**Q: Turn twelve of a Claude Sonnet 5.6 conversation needs less effort than turn one did. Any supported way to dial it down without starting over?**

A: Use per-message effort, the feature for changing the effort level partway through a conversation. It is in beta and available on supported platforms, so confirm that yours is one of them before you design around it.

Effort on Claude Sonnet 5.6 has five levels and defaults to `medium`. To decide which level suits which turn, compare quality and cost on your own tasks, because a level might not produce the same amount of thinking as on other models. Try `max` last, since it can use many more tokens without a better result.